"Get that right, and the tools compound." The thing to get right, in this remark from a Q&A with Anthropic, is the starting material for AI work: trusted content and trusted context. The remark covered a range running from a public epilepsy assistant called Sage to the drafting of a grant, all built with Claude. It came from David-Alexandre Jost, who described this as the common origin of everything the Epilepsy Foundation has built with Claude, where he serves as Chief Technology and Innovations Officer.